While sketching a transcript browser for a robotics startup, a front-end developer wants two tabs: one for work done on engineers' laptops and one for work done on hosted infrastructure. Reading up on errors from Claude Platform's Compliance API, he meets the words "local" and "remote" and wonders whether they describe where his own server sits. They describe where the session runs. In Compliance API terms, a local session runs on a user's machine and a remote session runs in the cloud. His laptop tab therefore maps to local sessions and his hosted tab to remote sessions. The distinction affects error handling too. The local session messages endpoint can return a 400 with the code `transcript_page_read_limit_exceeded`, and "local sessions temporarily unavailable" is an exception to the usual retry advice for 502, 503, 504 and 529 errors.